**Questions from a finance lead about Claude API costs, answered with the 2024 Developer Console**

*Can I see what the Claude API has cost us, and who spent it?*

Yes. On June 27, 2024, the Developer Console, Anthropic's web interface for API developers, gained a Usage tab and a Cost tab. Together they showed API usage and billing broken down three ways: by dollar amount, by token count, and by API key.

*We have a dozen API keys and three projects. Can the figures follow projects instead?*

Workspaces were built for that. Added to the Developer Console on September 10, 2024, they let an organization group its API keys and track usage by project.

*Seeing spend afterward is useful, but can we cap it?*

Workspaces also allowed custom spend limits or custom rate limits to be set. The same release let an organization control access with user roles.

*An engineer says our rate limits may be too low. Where do we check?*

The Rate Limits tab, the third tab introduced on June 27, 2024, displayed the API rate limits currently in effect.

*Is there a feature that lowers the bill itself?*

Prompt caching, which caches prompts so that they can be reused, arrived in the Claude API as a beta on August 14, 2024. Anthropic gave its benefit as up to 90 percent lower costs and up to 80 percent lower latency. Both figures were upper bounds, so a budget forecast should not assume them, and the price of reading from the cache differs by model.